**Q: My daemon grabs an access token once at startup and keeps calling the MCP server with it. Can I assume it lasts as long as the tokens I get from user logins?**

That assumption is unsafe. In the Model Context Protocol (MCP), client credentials tokens, which an application obtains with its own credentials and no user, typically have shorter lifetimes than user-delegated tokens. An MCP client using the OAuth Client Credentials extension must therefore implement token refresh logic that obtains a new token before the current one expires. If you build on the official MCP SDKs for TypeScript or Python, their built-in client credentials support handles token acquisition and refresh automatically. A hand-written client has to do the renewal itself.